**Resource IDs in `ant apply` files**

An ID such as `agent_...` or `skill_...`, written in place of a relative path, points an `ant apply` file at a resource that the project's files don't manage. `ant apply` is the `ant` CLI command (version 1.30.0 or later) that creates and updates Claude API resources from files. Any other kind of value is sent to the API exactly as written, for example this skill reference:

```yaml
skills:
  - {type: anthropic, skill_id: xlsx}
```